**Q: I nearly always launch Claude Code with restricting flags, so `/tui` keeps giving me "Cannot switch renderers in this session". Am I locked out of fullscreen for good?**

You aren't. The refusal happens because `/tui` restarts Claude Code and the restart can't carry your session's restrictions along. Start one session without them and make the switch there:

```text
/tui fullscreen
```

Claude Code saves the `tui` setting in that session, and every later session switches too. Going back works the same way: in a session started without the restrictions, run `/tui default`.